**Must I unpack and re-zip a Git host's download before marketplace validation because of the outer folder? And can I trust the commit it reports?**

Re-zipping isn't needed for the folder. `validate_archive` in the Claude Enterprise Plugins API accepts a `.zip` whose contents sit either at the root or inside one wrapping folder, and a Git host's download has that second layout. The file must also be at most 32 MB and use only DEFLATE or STORE compression.

Treat the commit with caution. For an archive downloaded from a Git host, the validation report's `commit_sha` is the commit that the host recorded in the ZIP file's comment field, if it recorded one. The API passes that value along without verifying it, so it doesn't prove that the files match the commit.